**Where an agent can test and build a mobile app**

To test a mobile app, an agent needs something to run it on, and to ship it, the agent needs a machine that produces the release build. Both can come as cloud resources available on demand: iOS simulators and Android emulators for testing, and build machines for release builds. The Claude marketplace listing for the Expo connector says this is what the connector provides.